**Q: Can I assume one refusal equals one notification in Claude Managed Agents? I want to kick off a retry job each time I see one.**

Not if the session uses async tools. In that case, idle events that arrive later can repeat a refusal that was already reported, so a single refused turn may show up more than once. A job launched on every sighting could run several times for the same refusal.

Keep detecting refusals the normal way: on `session.status_idle`, check whether `stop_reason.type` or `stop_details.type` is `refusal`. Then have your handler remember that it has already acted, so that a repeated report doesn't start another retry. The detailed behavior is covered by the script and thread rules for async tools, which are worth reading before you design that logic.